**Launch checklist for a new organization webhook receiver**

Work through these items before relying on organization webhooks, the beta Claude API feature that sends events about your organization to a URL you register.

**1. Register the URL and save the secret.** With the Python SDK and an Admin API key:

```python
import anthropic

client = anthropic.Anthropic()

endpoint = client.beta.organization.webhooks.create(
    url="https://example.com/anthropic-webhooks",
    name="Key alerts",
    enabled_events=["external_key.failed", "external_key.recovered"],
)

print(endpoint.id)
```

The response contains the new endpoint together with its `signing_secret`. Store that secret securely, because only the create and replace-secret responses include it.

**2. Confirm that the listed events are actually sent.** The example subscribes to encryption key events. You can also register `user_profile.enforcement_action_opened` and `user_profile.enforcement_action_resolved`, but Anthropic doesn't send those two, so an endpoint will not receive them.

**3. Reject anything unverified.** Deliveries conform to the Standard Webhooks specification and arrive with three headers: `webhook-id`, `webhook-timestamp`, and `webhook-signature`. Give the signing secret to any Standard Webhooks library and check the signature before trusting the event.

**4. Answer inside 5 seconds.** Any `2xx` status is accepted. A different status, or no reply, is a failed attempt. Database updates, paging, and follow-up API calls belong after the response.

**5. Make repeats harmless.** One event can reach the endpoint more than once. Each copy has the same event `id`, which equals the `webhook-id` header, so record the IDs you have handled and skip any that you see again.